**After archiving the compromised MCP tunnel, do our other tunnels need checking?**

*We archived the affected tunnel in Claude Enterprise. Can we move on?*

Check each tunnel before continuing if either of these holds:

- An Owner's account could also be compromised. Secure that account first, then check.
- A cluster or host could be exposed, and the tunnel's page showed "Use connect tokens for this tunnel" or a **Beta token**.

Older releases need extra care. If you have to check a tunnel on a release before 3.0.0, ask your Anthropic account team for the check, and don't revoke any certificate until then. When neither case applies, continue with the rest of the compromise response.